**A `user` entry that holds tool output**

In a remote session that the Compliance API's Retrieve remote session messages endpoint returns as the user's chat (the case for some products), the output of a tool arrives under the `user` role with `sent_by_user_id` set to null, inside `tool_result` blocks. Other people's messages and sensitive data can be part of that output. The matching request shows the assistant's original arguments, not any edits the user made afterward, and may be one the user never saw. It appears as `tool_use` blocks in an `assistant` entry.